**`skills-2025-10-02` after August 19, 2026**

`skills-2025-10-02` was the beta header for Agent Skills and the Skills API at `/v1/skills`. Both came out of beta on the Claude API on August 19, 2026, so the header was no longer required. The relief covered Messages API requests that load Skills through the `container` parameter as well. Nothing broke for integrations that left the header in place, as those requests continued to work unchanged.